**The journal in the Claude orchestration mode example is just a JSON file. Fine to keep for a long-running deployment?**

Replace it. The Python example, which fans tasks out to parallel subagents, routes each subagent run through its journal, and that journal is a local JSON file because the example is deliberately small.

A production harness typically adds durable journaling by swapping the file for a store with two properties. First, it survives process restarts. Second, it is safe under concurrent writers across machines, so workers on different hosts can record to it at the same time. Journaling as a pattern carries over unchanged from the example; the storage underneath is the part that becomes more robust.